Debugging a beekeeping app's hive-inspection agent, a developer fetches what happened in a session and logs the whole response object. What he wants is a tidy printout with one line per event.

With the Claude Managed Agents TypeScript SDK, the polling call is `client.beta.sessions.events.list(session.id)`. The awaited result keeps the events in its `data` property, so an ordinary `for...of` over `events.data` visits them. Each one exposes `type`, the kind of event, and `id`, its identifier:

```typescript
import Anthropic from "@anthropic-ai/sdk";

const client = new Anthropic();

const events = await client.beta.sessions.events.list(session.id);
for (const event of events.data) {
  console.log(`${event.type}: ${event.id}`);
}
```

Here `session` is the existing session he is inspecting. Lines with the type `agent.custom_tool_use` show where the agent asked for one of the app's own functions.